**Q: File reads already load `SKILL.md` fine in my agent. Why would I bother building a separate activation tool for Agent Skills?**

You don't have to, but a dedicated tool such as `activate_skill`, which takes a skill name and returns the content, gives your agent control that a raw file read lacks. It can:

- Decide what content is returned, for example by stripping the YAML frontmatter or preserving it.
- Wrap the content in structured tags so it can be identified during context management.
- List bundled resources, such as `references/*`, alongside the instructions.
- Enforce permissions or prompt the user for consent.
- Track activations for analytics.

If none of these matter to you, file-read activation remains the simplest approach when the model has file access.